**Interview practice: operating a Claude API integration**

An interviewer hiring a platform engineer might ask these four questions. A strong answer follows each.

**"A log shows a Claude API response, and we run several organizations. Whose request was it?"**
I would look at the `anthropic-organization-id` response header. Anthropic added it to all API responses on February 10, 2025. Its value is the ID of the organization associated with the API key that made the request.

**"We want scripts to manage our organization's resources. What do we use?"**
The Admin API. It was released on November 21, 2024, to let users manage their organization's resources programmatically.

**"Our capacity spreadsheet has one cell labelled 'tokens per minute'. Is that enough?"**
Not for the Messages API. A rate limit caps usage over time, and on November 20, 2024, the single tokens per minute limit was replaced by two limits: input tokens per minute and output tokens per minute. The spreadsheet needs a cell for each.

**"A config file names a model by alias. How do we learn the real model ID?"**
The Models API resolves a model alias to its canonical model ID. It can also validate a model ID and query which models are available. Those three uses were listed when it became available without a beta header on December 17, 2024.